**Q: How do I make Claude Sonnet 5.5 respond without thinking first? `disabled` is rejected.**

Claude Sonnet 5.5 doesn't accept `thinking: {"type": "disabled"}`. It uses a different type, `between_tools`, to turn off up-front thinking, and you need to keep effort at `high` or below:

```json
"thinking": {"type": "between_tools"},
"output_config": {"effort": "high"}
```

In this mode, Claude Sonnet 5.5 does no thinking before it responds. You can still see thinking blocks in the Claude API response, though: the brief updates that Claude Sonnet 5.5 writes between tool calls are returned as thinking blocks. Keep your handling for that block type in place if your app uses tools.